**Repairing an SSH host whose settings folder another account could change**

A Claude Desktop SSH remote session can stop with `Couldn't start Claude Code on <host>` and details that point to an owner, a mode or a symbolic link in `/etc/claude-desktop-ssh`. Such details mean that another account may have been able to alter the folder's contents. Running `chown` or `chmod` on the existing settings file is unsafe, because an account that has it open can still write to it. After reading the warning about lost turns, which covers this work, root on the host creates a clean folder from a terminal and swaps it into place. That clean folder is `/etc/claude-desktop-ssh.new`.